**Q: What order should I try things in before committing to a multimodel Claude architecture?**

Tune one model first, in three steps.

1. Sweep effort on the model you already use, meaning run your tasks at each effort level and record score and spend. Most workloads end here and never need a second model.
2. If the sweep reveals a quality gap, price the stronger Claude model running alone at low effort.
3. Only then consider a pairing, such as an advisor (a smaller model escalates to a frontier model) or an orchestrator (a frontier model delegates bulk work).

The bar for step three is high. The pairing has to beat the single model's whole curve of score against spend, and winning against one effort setting doesn't clear it.